An in-house practice serves a single client, so Anthropic's privacy-legal plugin from the claude-for-legal repository can work for it entirely from practice-level context. Private-practice users, who handle many clients, get per-matter separation switched on during the cold-start interview that the plugin runs at first use. It can also be enabled by hand, by editing the block headed `## Matter workspaces` in the practice-level CLAUDE.md. Without either step the matter-workspace feature stays in its default state, which is off.